# Design note: shared project memory on a self-hosted environment

**Goal.** Several Claude Managed Agents sessions run on our self-hosted environment through the Claude API and should share project conventions. We will use a memory store, a beta feature that keeps text documents (memories) beyond the end of a session.

**Attachment.** The procedure matches cloud environments: the store is an entry in the session's `resources` array at creation. Self-hosted environments accept no resource type other than `memory_store`, so the design cannot rely on file resources.

**Platform limits.** Self-hosted sessions cannot use memory stores on Claude Platform on AWS or on Claude Models on Google Cloud (Anthropic managed). Moving to either platform would require revisiting this design.

**Consistency.** In a self-hosted sandbox the store is not mounted live. Our environment worker downloads it before the agent's tools run and syncs that local copy with the store. An edit made in one session travels to the store, and on to other sessions, only at a sync. We therefore do not assume that a write is instantly visible elsewhere.

**Management outside sessions.** Stores are directly manageable through the API. We will seed the conventions before any session runs, and later use the API to review memories and fix bad ones. This Python SDK code seeds a file and prints the contents listing:

```python
client.beta.memory_stores.memories.create(
    store.id,
    path="/formatting_standards.md",
    content="All reports use GAAP formatting. Dates are ISO-8601...",
)

page = client.beta.memory_stores.memories.list(store.id, path_prefix="/")
for item in page.data:
    print(item.type, item.path)
```

Each item in `page.data` carries a `type` and a `path`. The server defines the ordering and keeps it stable.